**`BetaAsyncAbstractBrowserToolset20260801` and import paths**

`BetaAsyncAbstractBrowserToolset20260801` is the base class for browser toolset drivers used with `AsyncAnthropic` in the Anthropic Python SDK. Its members, its `_browser_state` method and its `close` method are all `async def`. Imports come from three modules: driver classes and results from `anthropic.tools.browser`, errors from `anthropic.tools`, and generated inputs, blocks and `*Param` types from `anthropic.types.beta`.

```py
from anthropic.tools.browser import BetaAsyncAbstractBrowserToolset20260801, BetaBrowserNavigateResult
from anthropic.tools import ToolError
from anthropic.types.beta import BetaBrowserNavigateInput
```